When a Claude API key that used to work starts having its requests refused, its `status` is worth checking. A value of `inactive` is what a key shows once it has been turned off, and the refusals continue until the key is enabled again. The call that puts a key into this state is the Disable API Key endpoint in the beta organization API, `POST /v1/organizations/api_keys/{api_key_id}/disable`.